`client.Skills.List` and `client.Skills.Delete` list skills and delete a skill in the Anthropic Go SDK. `List` accepts an `anthropic.SkillListParams` value, sends GET /v1/skills, and returns `(*pagination.PageCursor[anthropic.Skill], error)`. `Delete` accepts the skill ID string and an `anthropic.SkillDeleteParams` value, sends DELETE /v1/skills/{skill_id}, and returns `(*anthropic.DeletedSkill, error)`.

```go
// Signatures
client.Skills.List(ctx context.Context, params anthropic.SkillListParams) (*pagination.PageCursor[anthropic.Skill], error)
client.Skills.Delete(ctx context.Context, skillID string, body anthropic.SkillDeleteParams) (*anthropic.DeletedSkill, error)
```